An administrator was documenting what the Office assistant reports when something breaks. A new hire hit an error just after signing in, a veteran hit one mid-task, and he needed to know whether both reports looked alike.

For members of a Claude for M365 deployment managed from the Enterprise Admin Console, the answer depends on whether the member has connected to the organization's provider. Before that, error reports sent to Sentry follow the rules for a Claude account sign-in, which include the account ID, the hosts contacted, and the browser's user agent string.

After connecting, reports follow the rules for third-party platform deployments. Once the add-in has loaded the user's sign-in, each such report holds only the error type, its place in the code, the add-in's version, the Office app with platform and version, the sign-in type, and the failed built-in tool's name.